**Q: A colleague told me that in Full Protocol mode the anthropics/healthcare clinical-trial-protocol skill lets you look over a draft before it produces the final document. Is that right?**

A: Yes. After you select "Full Protocol" from the main menu, Anthropic's clinical-trial-protocol skill guides you through Steps 0-5 in sequence. It pauses after Step 4 so that you can review the draft protocol, and it generates the final protocol document when you are ready. Step 0 collects device or drug information, Step 1 researches similar protocols, and Steps 2, 3 and 4 write protocol sections 1-6, 7-8 and 9-12 respectively. The pause therefore comes once those twelve sections are drafted and before Step 5 creates the file for stakeholder review.